While drafting dialogue files for a game in Claude Code, a narrative designer named Yuki gets the message "Output blocked by content filtering policy". She asks her teammate whether it was a one-off glitch that Claude Code gave up on too quickly.

If the block came early in the response, Claude Code had already tried again. The API has an output content filter that can halt a streaming response. When it does so before Claude has either finished thinking or begun any text or tool call, Claude Code automatically sends the request a second time. That single re-send counts within the normal retry budget, and there is no third attempt.

In that early case, the message appears when the filter halts the second response too. For Yuki, it means two separate responses to the same request were stopped.